`AnthropicSseException` is the Claude C# SDK's class for an error event that arrives inside a stream. It sits beside `AnthropicApiException`, which catches every error response, and `AnthropicServiceException`, which catches error responses and stream error events together. The other SDKs divide this differently. Python's `APIStatusError` handles both a stream error event and every error response, and TypeScript uses `APIError` for an error event in a stream.